A backend developer at a payments startup already keeps every transaction in MongoDB Atlas. She wants a hosted Claude agent to look up similar past cases, follow links between accounts and save its conclusions, but she can't find a "connect MongoDB" switch and wonders whether she must wait for one.

She doesn't have to wait. The Claude Cookbook recipe "Fraud Review Agent with MongoDB Atlas and Claude Managed Agents," published June 22, 2026, connects Atlas to an agent running on Claude Managed Agents using only the standard Managed Agents patterns: custom tools and MCP toolsets. No platform-level MongoDB integration is required.

In that recipe, Atlas plays three roles for the agent. It is the retrieval engine, the graph store and the system of record. The recipe shows three credential-safe ways to connect the database, then builds a fraud-review agent that pauses for a human on risky calls.